**Bash `tool_parameters` in Claude Code telemetry**

`tool_parameters`, a JSON string on Claude Code's `claude_code.tool_result` OpenTelemetry event, is emitted when `OTEL_LOG_TOOL_DETAILS=1` is set. For the Bash tool it includes `bash_command`, `full_command`, `timeout`, `description` and `dangerouslyDisableSandbox`. The desktop app has a workspace Bash tool that also reports its `tool_name` as `Bash`, but its parameters are limited to three keys: `bash_command`, `full_command` and `timeout`.